**The manifest of an MCP Bundle**

An MCP Bundle (MCPB, file extension `.mcpb`) is a zip archive that holds a local MCP server and a file named `manifest.json`. Claude Desktop installs it as a desktop extension, and the server runs on the user's machine over stdio. The manifest is required metadata, and it answers four questions:

1. What does the bundle do?
2. How is it run?
3. Which tools does it provide?
4. What configuration does it need?

The fourth question has a visible result. When the manifest defines a `user_config` section, Claude Desktop automatically generates a settings UI for the extension from it. The user configuration section of the MCPB Manifest Spec gives the full `user_config` schema, along with the configuration types, validation constraints, sensitive-data handling and multi-select patterns.

The manifest also points to the extension's icon. An icon is optional but recommended. The developer places `icon.png` in the bundle root, or uses a custom path, and references it in `manifest.json`.

Three references in the `modelcontextprotocol/mcpb` GitHub repository document the format:

| Reference | Location in the repository | Contents |
| - | - | - |
| MCPB Manifest Spec | `MANIFEST.md` | Full schema with all fields |
| Example manifests | `examples` directory | Real-world implementations |
| CLI documentation | `CLI.md` | Command reference |

A developer can generate the manifest with the MCPB CLI by running `mcpb init`, and `mcpb pack` then bundles the manifest and the server into the `.mcpb` file.